"Your landing page has 3 seconds. Make them count." is an example of the punchy, direct, sometimes witty tone that suits Twitter/X. Other channels get different treatment: a professional, thought-provoking, concise tone fits LinkedIn; a personal, helpful, action-oriented one fits marketing emails; and an informative, conversational, educational one fits a blog. These recommendations appear in the tone-by-channel guide of the brand-review skill, part of Anthropic's Marketing plugin.